**Q: I approved version two of a skill in our Claude organization library. Should I email everyone and ask them to reinstall it?**

There's no need. In a Claude Team or Enterprise organization, when you approve a new version of a published skill or plugin, everyone who uses the item gets the update automatically.

Before approval, nothing changes for them: users stay on the currently approved version while the new one waits for review. That gives you time to open the request on the "Requests" tab of Organization settings > Plugins & skills and read what changed since the currently published version before the update reaches anyone.